# Design note: bulk product descriptions on the Message Batches API

**Goal.** Generate descriptions for a very large catalog without slowing the chat feature that calls the Messages API. The job uses the Message Batches API, which processes Messages requests asynchronously.

**Rate limits.** Batch usage does not count against Messages API rate limits, so the chat feature keeps its capacity. The submitter must still respect two batch-side constraints: HTTP request-based rate limits, and limits on the number of requests awaiting processing.

**Chunking.** The catalog is split across multiple batches for manageability. Each batch stays within 256 MB in total size, since a larger request might come back with a 413 `request_too_large` error.

**Preflight.** One request of the final shape is sent through the Messages API before any batch goes out, to catch validation errors early.

**Shared prompt.** All requests begin with the same long style guide. Prompt caching, which reuses a prompt prefix shared across requests, works in batches, so every request marks the guide with an identical `cache_control` block of `{"type": "ephemeral"}`. Hits are best-effort only, because batch requests can run concurrently and in any order. The design does not assume that every request reads from the cache.

**Monitoring.** A worker polls batch status at regular intervals, and retry logic resubmits failed requests.

**Workspace placement.** The submitter and the results collector make their API requests in one Workspace, because batches are isolated to the Workspace that created them. Outside those API requests, access is limited to users with permission to view Workspace batches in the Console. If the team wants results fetched only by the collector, Console downloads can be disabled per workspace or at the organization level.